The cloud bill for a campsite-review summarizer shows no storage line related to Claude, and the developer wonders where the workspace's retained data is going. She never created a bucket.

Her Claude Platform workspace is on the **Anthropic managed** card in the Claude Console. Workspaces on that card use Anthropic-managed storage, which is storage that Anthropic runs. The card is the default for the Claude models that require 30-day data retention, so a workspace can be there without any bucket of its own.

This also settles the workspace's status: it isn't on Enterprise Frontier Safeguards (EFS, in beta), because Anthropic stores encrypted copies of its prompts and responses. EFS is Zero Data Retention for eligible organizations and requires customer-owned storage, a bucket in the company's own cloud account. Moving to EFS would mean setting one up.